Being able to open a tool-call trace, or an artifact that an agent wrote and then reused, lets a developer explain why one variant of a Claude-powered app outscored another. Evals offering that view are preferred for hill-climbing over those that report only a change in score, since a bare change can't be attributed and might not carry over to other cases. An eval with this visibility is said to have an inspectable mechanism.